An engineer at a legal research tool is ready for the last step of retiring an Amazon S3 bucket that Claude Platform workspaces wrote to. The bucket was set up with CloudFormation. She sees many stacks in the AWS account, isn't sure which one applies, and worries that deleting it will destroy the data.

With customer-owned storage for Enterprise Frontier Safeguards (EFS), a beta feature, deleting the bucket's stack is how a CloudFormation user removes Anthropic's access. The stack's name appears in the deploy command and takes one of two forms:

```
anthropic-storage-<RoleDigest>
anthropic-storage-<organization ID>
```

The second form belongs to a setup with fixed role names. Deleting the stack keeps the bucket and its key.

She deletes the stack only after the delete of the storage destination in the Claude Console finishes, or after her Anthropic account team tells her to.